Claude Frontier Deployed Engineer is the final badge of Anthropic's Frontier Deployed Engineer Residency, a program of Claude Frontier Academy. Residents earn it by being assessed on a final practical, which takes place after the 12-week residency in which they lead a Claude deployment at their own organization. Anthropic expects to award the first of these badges in early 2027.